**Briefing for Executives: Spreading What AI Pilots Teach**

**The recommendation.** Anthropic's Enterprise AI Transformation Guide advises designing AI pilots so that they reveal possibilities beyond their own immediate scope. Its reasoning is that ideas cross-pollinate between departments, and that this drives organic expansion past the original implementation plans.

**What it looks like.** The guide gives two illustrations. Marketing succeeds with content generation, and legal teams start imagining contract automation applications. Engineering demonstrates code review acceleration, and finance envisions automated report generation.

**The mechanism.** Anthropic suggests creating structured opportunities for cross-functional learning that accelerate the transfer of insight across the organization. One such format is an "AI Showcase," held monthly, in which pilot teams highlight their projects. The guide says sessions should contain three elements:

- Live demonstrations of AI capabilities
- Before-and-after comparisons of work processes
- Open discussion about challenges encountered and solutions discovered

**Challenges to expect.** The guide notes that even well-designed pilots meet obstacles, and it singles out four as among the most prevalent:

1. User resistance and adoption gaps
2. Data quality and availability issues
3. Integration complexity with legacy systems
4. Scope creep

Its position is that teams which anticipate common challenges and prepare response strategies prevent minor issues from derailing valuable initiatives.

**When new ideas arrive mid-pilot.** Additional applications discovered during implementation belong in a "next phase" backlog. The guide says that recording them there, rather than widening the current scope, protects the pilot's timeline and keeps good ideas from being lost.